**The `query` loop: what it yields and when it stops**

The loop over `query` in the Claude Agent SDK (Python or TypeScript) continues for as long as Claude is thinking, calling tools, observing their results and deciding on the next step. Every iteration delivers one message, which is Claude's reasoning, a tool call, a tool result or the final outcome. Two things end the loop: Claude finishing the task, or Claude hitting an error.